Quality has improved after an eval hill-climb, but the Claude-powered app is still slower or more expensive than its team would like, and neither concern was the goal of that run. The next step begins by tracing spending or elapsed time instead of reading failed eval cases again, while the same eval stays in place to confirm that quality does not slip. For spending, that workflow is `/claude-api cost-optimize`; for time, it is `/claude-api latency-optimize`.